**Two ways out of a speed-related error on Claude Opus 4.7**

An integration that began failing on July 24, 2026, while sending this to `claude-opus-4-7` had two fixes:

```
speed: "fast"
```

One was to stay on Claude Opus 4.7 and run at standard speed, which remained available. The other was to keep the setting and move to Claude Opus 4.8 or Claude Opus 5. Counting on an automatic drop to standard speed does not work here, although Claude Opus 4.6 behaves that way. The cause was the removal of fast mode for Claude Opus 4.7.